How long is a transcript kept in Claude Managed Agents (beta)? It remains until you delete it, since sessions are stateful resources. On retention programs, the feature is classed as not eligible for zero data retention, usually shortened to ZDR. The only case that departs from this rule is self-hosted Managed Agents under Legacy ZDR.